**Q: I'm new to this. If I have Claude Code run my eval across several models using the eval-audit-and-sweep skill, what charts should I expect at the end?**

Expect three PNG files. The skill comes from Anthropic's "Picking the Right Model" workshop at the Code with Claude conference, and its sweep phase runs an eval across models, thinking settings and effort levels. For the plots, it tells Claude to put pass rate (%) on the y-axis every time and a per-task average on the x-axis. The first chart uses average output tokens per task, the second uses average agent cost per task, and the third uses average time to last token per task. Claude is told to give all three the same layout so that they read as a set.